An operations engineer already gathers metrics from the agency's applications in one monitoring stack. To learn how often Claude's tool calls fail, she has been asking staff to report problems in a chat channel, and the reports are patchy.

Claude Desktop on Claude for Government can export telemetry to the agency's own OpenTelemetry collector. An administrator turns this on by setting **Telemetry endpoint** on the Config page to that collector. The export sends data only to the endpoint configured there. It carries tool-call metadata, namely tool name, connector, outcome, duration, and approval status, which gives her the failure picture she wanted. Prompt, response, and tool content are a separate matter: the **Telemetry content capture** setting on the same page adds them only for the categories an administrator selects, and nothing is selected by default.